Simplicity is the reason Claude Code does not parse tool calls when it checks whether the user's email address is going out as a client's identity. It looks through the whole text for the address, whether uppercase, lowercase or percent-encoded, and then for a word declaring who is calling. Those two matches make up the test that the privacy mod, a Claude Code plugin, applies in its `tool.check` hook, which reads each tool in its own way.